`initial_events` merges session creation and outcome delivery in Claude Managed Agents (beta). A `user.define_outcome` event (a task plus a grading rubric) placed in this array is the same event with the same rules as one sent afterward, and only one round trip is needed. The array may hold a single such event; two or more reject the whole create with a 400. In Python:

```python
session = client.beta.sessions.create(
    agent=AGENT_ID,
    environment_id=ENVIRONMENT_ID,
    initial_events=[{
        "type": "user.define_outcome",
        "description": "Build a DCF model for Costco in .xlsx",
        "rubric": {"type": "text", "content": RUBRIC_MD},
    }],
)
```